Matter-close, a skill in the litigation-legal plugin of Anthropic's claude-for-legal repository, records one of seven resolution types for a closing matter, each with its own details:

- `settled`: counterparty, dollar amount, structural terms
- `dismissed`: with or without prejudice, by what mechanism
- `judgment-for-us`: at what stage, appeal exposure
- `judgment-against-us`: at what stage, appeal status, exposure crystallized
- `withdrawn`: by counterparty, circumstances
- `consolidated`: merged into another matter, with the parent matter's slug
- `other`: with explanation